**When custom-role connector permissions can't load**

Connector permissions on Claude Enterprise custom roles decide which connectors and tools a member with the "Custom" role can use. If these permissions briefly can't load, a banner reports that connectors couldn't load and offers a retry. Access fails toward denying, never toward granting. No blocked tool ever reaches the connected service.